**Fetching, executing code and editing text from Go**

Web fetching through Claude became available to Go programs with release 1.12.0 of `anthropic-sdk-go` on 2025-09-10, under the tool name `web_fetch_20250910`. A dated code execution tool arrived a week earlier in release 1.10.0 (2025-09-02) as `code-execution-2025-08-26`. For text editing, the Anthropic Go SDK shipped two versions: release 1.7.0 (2025-08-05) brought `text_editor_20250728`, and release 1.3.0 (2025-06-03) had brought `text_editor_20250429`.